**What does a string like `fallback-credit-2026-07-01` actually do? It showed up in a Claude integration I inherited, and I'm tempted to delete it.**

Leave it in if the code retries refused requests itself. That string is a beta header. On Claude Platform, beta headers give access to experimental features and new model capabilities before they become part of the standard API.

This one opens fallback credit on the Messages API, available in beta on select models such as Claude Opus 5.5 and Claude Sonnet 5.5. When a request is refused, the response can include a `fallback_credit_token`, and putting that token on a retry to another model means content the first model read from cache is billed at the read price. The header belongs on both the first request and the retry.